**Q: I've run monoliths for years. Am I right that the resilience case for modern architectures comes down to stopping one failure from taking everything else down?**

Yes, that is the core of how Anthropic's Code Modernization Playbook puts it. The playbook says resilience improves dramatically when potential failures are isolated, so an issue in one service no longer cascades through the entire system. It names three patterns that modern architectures implement to keep services available even when individual components fail: circuit breakers, retry logic and graceful degradation.

The playbook goes one step further. It says this approach turns brittle systems, which need complete downtime for updates, into "antifragile" systems, meaning ones that grow stronger through controlled failure and continuous improvement.